**Q: I seeded my collection and ran a search right away, but results came back empty. How does the Claude Cookbook's MongoDB Atlas fraud-review example for Claude Managed Agents avoid that?**

Atlas Search is eventually consistent, so an index can lag behind documents you just inserted. The Python notebook (published June 22, 2026) handles this with its helper `ensure_indexes`, which creates the vector and Atlas Search indexes if they are absent and then blocks until both are queryable and reflect the freshly seeded documents. A second helper, `preflight`, reports any issues, and an assertion stops the run unless its `ok` value is true:

```python
ensure_indexes(coll, dim=EMBED_DIM)
check = preflight(coll)
for issue in check["issues"]:
    print("PREFLIGHT:", issue)
assert check["ok"], "Fix the preflight issues above before continuing."
```

Here `coll` is the `pymongo` collection of transactions and `EMBED_DIM` is the embedding dimension.